**Three non-negotiables for grades 9–12 science**

The science guidance in Anthropic's `k12-lesson-plan-creation` skill (repository anthropics/k12-teacher-skills) sets three requirements, called non-negotiables, for any high school lesson the skill drafts. They concern mathematics, uncertainty and society.

The first holds that mathematical models are "explanatory, not decorative." The test is whether a student can tie an equation or graph to a physical mechanism. When that link is missing, the skill classes the work as calculation and declines to call it modeling. A student therefore has to say what every variable represents and why the relationship takes the form it does.

Uncertainty is the subject of the second requirement, which says it must be made explicit. High-quality high school science, in the skill's view, acknowledges the places where models break down, the places where data is limited, and the questions that remain genuinely unknown. The reason offered is epistemic: presenting scientific knowledge as a set of settled facts undercuts the goal the standards have for how students understand knowledge.

The third asks that science–society connections be substantive and never tacked on. Grades 9–12 lessons reserve a 5-minute phase named Science-Society Connection for explicit discussion of implications, asking how the scientific understanding connects to a real-world decision, a policy or an ethical question. The skill describes this discussion as belonging to the NGSS vision for high school science, so it does not count as optional enrichment. Pointing at a "real-world connection" falls short of the requirement; students must build a line of reasoning that starts in the science and arrives at the social or ethical implication.